**No SDK, raw HTTP to the Claude API. How do I select version 2026-10-21?**

**Answer:** Send the `anthropic-version` request header with the value `2026-10-21`. When you call the Claude API directly, that header is how you choose the API version. Here is a Messages API request in cURL that uses the new version with the `claude-opus-5-6` model:

```bash
curl https://api.anthropic.com/v1/messages \
  -H "x-api-key: $ANTHROPIC_API_KEY" \
  -H "anthropic-version: 2026-10-21" \
  -H "content-type: application/json" \
  -d '{
    "model": "claude-opus-5-6",
    "max_tokens": 1024,
    "messages": [{"role": "user", "content": "Hello, Claude"}]
  }'
```

If you are coming from `2023-06-01`, release the header change together with your fixes for the breaking changes in `2026-10-21`, and test against the new version first.